After nine rounds of tuning a Claude tutor for high-school chemistry, a developer keeps pasting scores into a spreadsheet so she can sort by cost, then hunting through folders for the edit behind each row.

The `/claude-api hillclimb` workflow, which changes a Claude app and re-scores it on a fixed eval each round, generates an HTML report that can replace the spreadsheet. In the full report viewer, the Summary tab at `report.html#tab=summary` is exactly the status table, the per-round record of change, test and train scores, latency, tokens, tool calls and cost. The tab is sortable, and the diff drawer, which shows the patch applied in a round, is one click away on a variant row. This holds for the full viewer. The lite report shows only the primary metric, so with that version she would read the markdown status table for the other columns.